**`workspace_id` (Update Federation Rule)**

In the Claude API's Update Federation Rule endpoint, the `workspace_id` body parameter replaces the rule's existing single workspace enablement, and the previous one is removed. The request is rejected with 400 if the workload identity federation rule is enabled for more than one workspace. For such rules, use the `/federation_rules/{federation_rule_id}/workspaces` sub-resource instead. `YOUR_WORKSPACE_ID` below is a placeholder.

```json
{
  "workspace_id": "YOUR_WORKSPACE_ID"
}
```